**Questions to ask before adding the Breezing connector to Claude**

*Who is Breezing for?*
Breezing is crypto accounting software aimed at accountants, finance teams and Web3 businesses. The Claude marketplace lists it as a connector for categorizing, reconciling and booking crypto in a ledger.

*How much access does Claude receive?*
That depends on a Breezing API key, the credential created in company settings. The user picks which companies the key covers and sets read or write permission separately for each company.

*Can the access be withdrawn later?*
Yes. The key is revocable at any time.

*Can Claude change company or contact records?*
The connector includes tools for this area. Companies are handled by `companies_list`, `company_get` and `company_update`. Contacts are handled by `contacts_create`, `contacts_get`, `contacts_list` and `contacts_update`. Assets have `assets_list` and `assets_update`, and issues have `active_issues_list` and `active_issues_refresh`.

*Can Claude remove a record through the connector?*
No. The Breezing connector never deletes records. Destructive actions remain in the Breezing dashboard, so a team that needs to take one does it there.

*What does setup involve?*
The user signs in to Breezing and creates an API key under Company settings. The user then adds the Breezing connector in Claude and pastes that key on the authorization page.

*Where is the documentation?*
It is published at https://learn.breezing.io/mcp/introduction.